A client service associate prepares the materials for his lead advisor's yearly meetings. For each family he has to reconstruct what they wanted a year or two ago, what has happened since and what was promised.

The `household-review-pack` skill in the Zocks Advisor Intelligence plugin, available in the Claude marketplace, prepares an annual or semi-annual household review from the last 12 to 24 months. The review sets goals then against goals now. It covers what changed in the household's finances and in their life, the decisions taken and the commitments made. Those are the items he has been piecing together by hand.

The material comes from Zocks' structured meeting intelligence alone. The skill requires the Zocks MCP connection, the link between Claude and Zocks, and refuses to run without it, so uploading old meeting transcripts will not work as an alternative.